# Worked example: a CI health report for facebook/react

An on-call engineer wants a short account of a repository's continuous integration (CI) state. The Claude Cookbook's observability agent (September 12, 2025) produces one by pairing the Claude Agent SDK for Python with the GitHub MCP server, which exposes GitHub operations as tools through the Model Context Protocol.

The prompt defines the report:

```python
prompt = """Analyze the CI health for facebook/react repository.
Examine the most recent runs of the 'CI' workflow and provide:
1. Current status and what triggered the run (push, PR, schedule, etc.)
2. If failing: identify the specific failing jobs/tests and assess severity
3. If passing: note any concerning patterns (long duration, flaky history)
4. Recommended actions with priority (critical/high/medium/low)
Provide a concise operational summary suitable for an on-call engineer.
Do not create issues or PRs - this is a read-only analysis."""
```

Its last line is what makes the job read-only. The options allow `["mcp__github"]` and block only `Bash`, `Agent`, `WebSearch` and `WebFetch`, so no GitHub tool appears in `disallowed_tools`.

The loop opens a client, sends the prompt and collects the messages. In this snippet, `options` is a `ClaudeAgentOptions` object holding those settings, the server dict and `model="claude-opus-5-5"`.

```python
messages = []
async with ClaudeSDKClient(options=options) as agent:
    await agent.query(prompt)
    async for msg in agent.receive_response():
        messages.append(msg)

report = messages[-1].result
```

During the recorded run, `claude-opus-5-5` began with `mcp__github__get_file_contents` and `mcp__github__list_commits`. It then added `mcp__github__list_pull_requests`, went on to `mcp__github__get_commit` and repeated `mcp__github__pull_request_read` calls, and finished with two `mcp__github__search_issues` calls. Each name begins with `mcp__github__` because the server was registered under the key `github`.